**Scope planning sheet: four Claude Enterprise scripts and the keys they need**

A scope is a permission attached to an Enterprise Admin API key. In a Claude Enterprise (claude.ai) organization, two things decide which scope an Admin API user management call needs: the resource and the HTTP method. The sheet below works this out for four scripts.

| Script | What it does | Scope |
| --- | --- | --- |
| Roster export | `GET` on members and invites | `read:members` |
| Invite sender | `POST` and `DELETE` on invites | `write:members` |
| Group viewer | `GET` on groups | `read:rbac_groups` |
| Group builder | `POST` and `DELETE` on groups | `write:rbac_groups` |

Members and invites share one pair of scopes, so a script that removes members also uses `write:members`. Groups have a pair of their own.

**Custom roles.** The roster export can add role details with the key it already has, because the custom-role endpoints accept `read:members`. There are three, all reads: `GET /v1/organizations/rbac_roles`, `GET /v1/organizations/rbac_roles/{rbac_role_id}` and `GET /v1/organizations/rbac_roles/{rbac_role_id}/permissions`. The sheet has no row for writing roles, since the API cannot alter custom roles or the groups they are attached to. An administrator makes those edits in claude.ai organization settings at https://claude.ai/admin-settings.

**Merging the readers.** If the roster export and the group viewer become a single script, it can hold `read:members` plus `read:rbac_groups`, or it can use `read:org_audit`. That scope is read-only and reaches each user management `GET` endpoint, across members, invites, groups, group members and custom roles. It does not serve the invite sender or the group builder, which still need their write scopes.